**Q: Checking my understanding of the memory tool in Claude's beta Messages API: `view` works on folders as well as files, and the line range is just a pair of numbers?**

Both points are correct. The `view` command, typed as `BetaMemoryTool20250818ViewCommand`, takes a `path` string that points to the directory or file to view. It also accepts `view_range`, an optional line range for viewing specific lines. That range is an array of numbers with `minItems: 2` and `maxItems: 2`, so it contains exactly two entries. A command that includes a range looks like this:

```json
{
  "command": "view",
  "path": "notes.txt",
  "view_range": [10, 20]
}
```

Since `view_range` is optional, a `view` command can consist of only `command` and `path`.